An energy utility builds its field-operations plugin on a Linux server from folders that several crews maintain. The bundle includes `Checklist.md` and `checklist.md`, a file named `rates#2.csv`, and a converter program under `bin/`. The upload is refused.

The file and path rules of the Claude Enterprise Plugins API, which apply to new plugins and new versions, catch all three:

- Two paths cannot differ only in letter case, Unicode normalization, or trailing dots and spaces, so one checklist must be renamed or merged.
- Paths may use only letters, digits, spaces, and `_ . - / ( ) ,`. The `#` has to go, and `rates (2).csv` fits.
- No file may sit under a top-level `bin/` directory, so the converter moves to another directory.

Paths must also be relative and free of `..`. A violation returns `400` and stores nothing.